**A ranking metric breaks apart when sliced**

Scoring a Claude app on how it orders cases relative to each other fragments once the cases are cut into slices, and a small eval is a poor candidate for dividing too. For both, the usual separation into train and test is the wrong choice. What replaces it has three parts: repeat each prompt to tighten the noise, show the analyzer a few chosen failure transcripts with no fixed slice, and run all cases every round. This is hill-climbing on an unsplit, whole set.